# Troubleshooting: a secure form or permission button is missing in Claude's built-in browser

These entries cover the browser that Claude Desktop opens beside a conversation.

**A login page loads, but no secure sign-in form appears.**
The form runs only in Claude Desktop on macOS or Windows. Even there, it isn't offered on every site or in every organization. Sign in on the site yourself, and keep the password out of the chat.

**Claude doesn't offer a secure form for a PIN, security answer, or API key.**
Update to the latest version of Claude Desktop, which these prompts require. If the form is still absent, the site may be one where it isn't available. Where it does appear, it's designed to keep your entry out of the chat, although Claude may be able to read a value that the site displays or leaves on the page.

**Claude doesn't offer a shared passcode, such as one for an event.**
Passcodes need the latest Claude Desktop version too, and not every organization has them. On Team and Enterprise plans, Claude offers a passcode it found only when the **One-time sign-in codes** setting is on. A passcode that Claude finds stays in the chat; Claude can also ask you for it.

**A CAPTCHA appears without Let Claude try.**
That button gives Claude permission to attempt a human check. It isn't available on every site or in every task, and on Team and Enterprise plans an owner must allow it first.

**An earlier Let Claude try permission no longer applies.**
Each permission covers a single check on a single site and lasts up to three minutes.